**Q: Surely `Model: "claude-opus-5-6"` is all I need in `BetaAgentNewParams`? I assumed the model was a plain string.**

For Claude Managed Agents in the Go SDK, `Model` is a struct. Its type is `anthropic.BetaManagedAgentsModelConfigParams`, and the model name belongs one level down, in the `ID` field. This is how an agent named "GitHub Assistant" is set to `claude-opus-5-6`:

```go
agent, err := client.Beta.Agents.New(ctx, anthropic.BetaAgentNewParams{
    Name: "GitHub Assistant",
    Model: anthropic.BetaManagedAgentsModelConfigParams{
        ID: "claude-opus-5-6",
    },
})
if err != nil {
    panic(err)
}
```

The struct is passed by value, with no `&` in front. Fields such as `MCPServers` and `Tools` go next to `Model` in the same params. The call lives under `client.Beta` because Managed Agents is in beta.